**What to install before building a Claude-backed ReAct agent in LlamaIndex**

Running a tool-calling ReAct agent the way the Claude Cookbook's March 2024 Python notebook does takes three pieces: the LlamaIndex framework, a connection to Claude as the language model, and an embedding model from Hugging Face. Each piece arrives in its own package. Claude support comes from `llama-index-llms-anthropic`, embeddings come from `llama-index-embeddings-huggingface`, and the framework is `llama-index`.

```python
%pip install llama-index
%pip install llama-index-llms-anthropic
%pip install llama-index-embeddings-huggingface
```